**Q: Writing error handling for our onboarding script. How do I tell apart the "you're not allowed" failures when registering Google Cloud customer-owned storage with Anthropic?**

Branch on `error.details.error_code` in the failed Admin API response. When you register a Google Cloud External Storage (Anthropic's record of your bucket) for Enterprise Frontier Safeguards (beta), three codes concern your organization's access:

- `provider_not_allowed`: your organization doesn't have customer-owned storage on Google Cloud Storage available to it. Contact your Anthropic account team.
- `grant_required`: your organization hasn't been approved by Anthropic to use customer-owned storage.
- `organization_not_eligible`: customer-owned storage isn't offered to your organization. The `message` either gives the reason or asks you to contact your Anthropic account team, so have the script print it.

The first code is specific to Google Cloud Storage, while the other two refer to customer-owned storage as a whole.